An event planner mentions her newly built Slack bot several times, and the terminal running it stays completely empty. For the Slack bridge to Claude Managed Agents in Anthropic's claude-quickstarts repository, a log with nothing in it means Slack isn't reaching the bridge.

Since the local setup exposes the server through an ngrok tunnel, she can inspect ngrok's request log:

```bash
curl localhost:4040/api/requests/http
```

She looks for POSTs to `/slack/events`, the route where Slack delivers mentions. If there are none, the quickstart's `skill.md` guide names two causes: Event Subscriptions wasn't saved, or Socket Mode is on. She should check both in the Slack app's settings, confirming that Event Subscriptions is On, has the Request URL `<url>/slack/events` and the `app_mention` bot event, and that Save Changes was clicked.